**While reading the Claude API reference I found `thinking_config_enabled` on `messages`. Is this the recommended way to make Claude reason?**

Only for earlier models. That entry documents extended thinking: thinking type `"enabled"` combined with a fixed budget in `budget_tokens`. Extended thinking is deprecated, and its remaining purpose is models where adaptive thinking isn't available, such as Claude Opus 4.5 and Claude Haiku 4.5. On a model that has adaptive thinking, for example Claude Opus 4.6 or Claude Sonnet 4.6, the migration path is to move requests that set `budget_tokens` over to adaptive thinking and effort. Models without extended thinking support return a 400 error for `"enabled"`.